A developer maintaining a language-tutoring chatbot on the Claude API has a scored test set and a list of money-saving ideas. He plans to try them in whatever order looks quickest, beginning with a comparison of models and looking at caching afterward.

An eval-driven cost-reduction search does not work as a grab bag. Its levers have a fixed order, and each position exists because running that step later corrupts or wastes the steps in between. The order opens with Step 0, a health check of prompt caching.

His plan shows why. If the tutor's cache is silently broken during the model comparison, the costs he records are inaccurate, and the comparison is wasted. So he first confirms that cache breakpoints are set, that the cached prefix holds no dynamic content, and that `cache_read_input_tokens` is nonzero in responses. Only then does he measure the other levers.